A finance director signing off on a deck doubts a forecast on the slide about industry size and asks how its numbers can be tested before she approves it.

Anthropic's Pitch Agent plugin gives four checks for a market sizing/TAM (total addressable market) slide, in the Content Mapping Reference of its pitch-deck skill (anthropics/financial-services). All source figures should match the original documents. The consensus should be calculated correctly, not just copied from one source. Projection years should be consistent across all figures. Projections based on CAGR, the compound annual growth rate, should match when manually verified, because the reference says projections should be verifiable using the CAGR formula. For the forecast she doubts, that last check means recomputing it by hand and comparing the result with the slide.